A scheduled deployment is a beta feature of Claude Managed Agents that lets an agent start sessions autonomously on a recurring cron schedule. The agent then completes its tasks on a predictable cadence, such as a compliance scan that runs once a week. Developers create and manage these deployments with the Deployments API, which is part of the Claude API and also lets them inspect the history of past runs.